A token count cannot be set directly on a context editing strategy in the Anthropic Java SDK: the edit builder offers nothing like `.inputTokensTrigger(N)`. The trigger is constructed on its own as a `BetaInputTokensTrigger` and then handed to the builder of the edit. That edit is either `BetaClearToolUses20250919Edit` or `BetaClearThinking20251015Edit`. At the request level, this beta Claude API feature runs on `client.beta().messages()` and receives a `BetaContextManagementConfig`.

```java
.contextManagement(BetaContextManagementConfig.builder()...)
```